**`timestamp_Gte` and `timestamp_Lte` in TRES Finance exports**

`timestamp_Gte` and `timestamp_Lte` are the parameters that set the start and end of a date range for TRES Finance reports whose `entitiesType` (the report's category) is LEDGER or AUDIT_LOG. Both take ISO 8601 values. The tres-report-create skill for Claude Code gives "Q1 2025" as an example, which becomes:

```json
{
  "timestamp_Gte": "2025-01-01T00:00:00Z",
  "timestamp_Lte": "2025-03-31T23:59:59Z"
}
```